**A teammate sees an error where the numbers should be**

Priya, an operations analyst on a Claude Enterprise plan, shared a status board that pulls from a connected app. On her screen it's full of figures. Her teammate opens it and finds an error in that panel.

Shared Claude artifacts run on the viewer's access. An artifact that pulls from connected apps uses the connections of whoever opens it, not those of its creator. When the viewer can't reach a data source, that part shows an error instead of the creator's data. The teammate needs his own access to that source for the panel to fill in.

There is one exception. A Claude Data dashboard shared with live sharing shows people in your organization results from your connection. If Priya wants colleagues to see figures drawn through her connection, that is the feature to use.